If you don't say where a repository should go, Claude Managed Agents (beta) mounts it in a folder named after the repository under `/workspace`, following the pattern `/workspace/<repo-name>`. To state the location yourself, add an optional field to the session's `github_repository` resource, as in this Python entry:

```python
{
    "type": "github_repository",
    "url": "https://github.com/org/repo",
    "mount_path": "/workspace/repo",
    "authorization_token": "ghp_your_github_token",
}
```

That field is `mount_path` in Python, `MountPath` in C# and Go, and `mountPath` in Java and PHP.